**Handover note to the incoming Organization Admin**

Hi Dana,

You're taking over our Enterprise Frontier Safeguards (EFS) setup on Claude Platform on AWS. EFS is still in beta. Here is what falls to you and what doesn't.

Start by signing in correctly. The work needs the Admin role in the Claude Console, and you get it from the AWS Console: open the **Claude Platform on AWS** service page, choose **Admin**, then click **Sign in**. Do that before clicking any Claude Console link I've sent, since a link opens in the Anthropic organization that your browser is already signed in to.

You won't build the bucket yourself. The Claude Console provides a setup file, and Marcus, our cloud admin, runs it. It creates the Amazon S3 bucket and a key, and it gives Anthropic access. Your part is in the Claude Console: connect the bucket, turn on EFS for each workspace that needs it, and attach a key if we use one.

Please don't repurpose one of our current workspaces. EFS goes in a new one regardless of how many we have, and the Default Workspace can't use it.

Line up reviewers too. Using our own bucket is customer-owned storage, which needs Anthropic Human Review off, so our people have to review Safety Cases. Plan on this bucket serving one Anthropic organization only.

When finance asks about cost, Anthropic charges nothing for EFS. The charges come from our cloud provider and cover storage, reads, writes and key operations, plus any network transfer that applies. Anthropic reaches the bucket from its own regions, which can affect that last item.

Good luck,
Lena